The effect of `--format auto` on an `ant` CLI list command is that results get printed. Without it, list commands run in a terminal open an interactive explorer by default. Reading the messages of a Claude Managed Agents session is a typical place to use the flag:

```bash
ant beta:sessions:events list \
  --session-id session_01JZCh78XvmxJjiXVy3oSi7K \
  --type agent.message \
  --transform 'content.0.text' \
  --raw-output \
  --format auto
```